Anthropic's text for reducing check-ins in Claude Opus 5.6 agents, placed at the end of the system prompt, includes this sentence:

```text
If the user knows and still says to go ahead, do it, unless a rule requires the approval or the stakes are very high.
```

An informed user's permission is thus normally enough. Any action that needs approval even after a go-ahead should be written as a rule in the system prompt. A prompt is not a guarantee, so a rule that must always hold should be enforced in the application too.